# The Delivery Gate in the Initiating-Coverage Skill

An initiation report is the document with which an equity analyst begins covering a company. Anthropic's GitHub repository anthropics/financial-services has a skill for producing one, called initiating-coverage, in its equity-research vertical plugin. Among the skill's assets is `assets/quality-checklist.md`, titled "Quality Control Checklist for Initiation Reports", which instructs Claude to verify that every item is complete before the report is delivered.

Two files make up the delivery: a DOCX report and an XLS financial model. Their names follow fixed patterns:

```
[Company]_Initiation_Report_[Date].docx
[Company]_Financial_Model_[Date].xlsx
```

The checklist opens with six conditions under the words "CRITICAL DO NOT DELIVER IF". Four concern the size of the DOCX and carry the label "INCOMPLETE": fewer than 30 pages, fewer than 25 embedded charts, fewer than 12 comprehensive tables, or fewer than 10,000 words. The absence of an XLS financial model is labeled "MISSING DELIVERABLE". Charts that are text descriptions instead of actual PNG/JPG files are a "MAJOR FAILURE".

Each of the four size minimums is also the bottom of a target range. The report should run 30-50 pages and 10,000-15,000 words, and it should hold 25-35 embedded charts, all real PNG/JPG images, along with 12-20 comprehensive tables. Placement is specified as well: charts and tables are interspersed through the document and are not grouped at the end. For a draft that comes in below 30 pages, the instruction is to stop and add more content.